A support engineer, Lucas, clicks a link in his team's wiki to a Claude conversation where a former coworker had worked through a tricky database migration. He gets this message: "Conversation not found. The requested conversation either doesn't exist or you don't have permission to access it."

The link broke because the coworker was removed from the organization. On Claude Team and Enterprise plans, remaining members lose access to a removed user's chats, and this covers chat snapshots that had been shared with the organization. The removal didn't delete the data, though. A removed user's data is still included in data exports run by the organization's Primary Owner, so Lucas can ask that person for an export. In Enterprise organizations, any configured custom data retention settings still apply to that data.